**Pointing a certificate at the right tunnel**

Renzo supports a retailer with separate MCP tunnels for its warehouse and its head office. Updating an inherited script, he searches the JSON body for a place to say which tunnel a CA certificate is for and finds none.

On the Claude Admin API's Create Tunnel Certificate endpoint, the tunnel is chosen in the URL. The path parameter `tunnel_id` is a string holding the ID of the Tunnel, such as `tnl_01Hx9Kp2RtQvMn3sWbYdLcF8`:

```
POST /v1/organizations/tunnels/tnl_01Hx9Kp2RtQvMn3sWbYdLcF8/certificates
```

The body carries the certificate itself in `ca_certificate_pem`. The response includes a `tunnel_id` field, so Renzo can confirm which tunnel the certificate was registered against.

Requests to this beta endpoint must send `anthropic-beta: mcp-tunnels-2026-05-19`. It is deprecated in favor of `/v1/tunnels` on the Claude API and will be removed after a migration window.